`anthropic_beta_bedrock_agents` is a data source in the Anthropic Terraform provider, which is developed in the GitHub repository anthropics/terraform-provider-anthropic and is in public beta. It reads agents and returns them as a list in its read-only `items` attribute. Because the provider is beta pre-release software, Anthropic warns that breaking changes may require updates to a configuration.

```hcl
data "anthropic_beta_bedrock_agents" "all" {}

output "agents" {
  value = data.anthropic_beta_bedrock_agents.all.items
}
```